# Worked Example: Keeping a Long Analysis Going with Server-Side Compaction

A developer has an agent on the Claude API that compares research findings with a user over many turns. Tool output is modest, and the whole exchange happens in one session. What keeps growing is the discussion itself.

**Step 1: State the goal.** Anthropic's engineering blog on effective context engineering for AI agents treats context as finite, with each additional token returning less than the last. The target is the smallest collection of high-signal tokens that gives the best chance of the desired outcome. The developer therefore asks which parts of the discussion the agent still needs.

**Step 2: Pick the strategy.** Compaction fits a conversation that has grown long. It distills what the context window holds into a high-fidelity summary, and the agent continues with minimal performance degradation. Claude Code relies on compaction for its long conversations in production, and pairs it with two complementary memory systems that provide persistence across sessions.

**Step 3: Handle the compaction block.** The developer follows the Claude Cookbook on context engineering (published March 20, 2026, run with `claude-sonnet-4-6`). Server-side compaction, the API's first-party implementation, produces a compaction block, and the application serializes that block back to keep the conversation going.

**Step 4: Test the summary.** The cookbook probes what survives compaction by asking probe questions. The developer writes questions about conclusions reached earlier in the analysis and checks the agent's answers after compaction.

**Step 5: Adjust if needed.** Should an important conclusion go missing, the developer can replace the default compaction prompt with one that preserves what this agent needs.